A ski resort's snow-report writer has an alert rule that labels one Claude API failure "typo in header." It fires on a 400 `invalid_request_error` with this message, where `<value>` is the value that was sent:

```
Unexpected value(s) `<value>` for the `anthropic-beta` header.
```

The developer compares the string character by character, finds no mistake, and concludes that the alert is broken.

The label is too narrow. The Claude API returns this message in two cases: the `anthropic-beta` request header holds a value that does not exist, or it holds a real value that the organization is not enabled for. The wording is identical, so the text alone cannot separate them. The error is not retryable in either case. She relabels the alert "beta value unknown or not enabled" and checks both the spelling and her organization's enablement.